`setup-token` is the key, inside the `tunnel-setup` Secret, under which a Helm install of a Claude Enterprise MCP tunnel keeps the Owner's setup token. It applies to the "Setup token" certificate option. These bash or zsh commands remove any old Secret, read the token at a silent prompt, and create the Secret only if the token isn't empty:

```bash
kubectl -n mcp-tunnel delete secret tunnel-setup --ignore-not-found
(
  printf 'Setup token: '; read -rs TOKEN; echo
  [ -n "$TOKEN" ] && printf %s "$TOKEN" |
    kubectl -n mcp-tunnel create secret generic tunnel-setup \
      --from-file=setup-token=/dev/stdin
)
```

Success shows as `secret/tunnel-setup created`. If your install has another name, use that name as the namespace.